When the headline goal of a math-proof siege run is already settled and certified by two separate verify queries, the closing steps shrink. A judge drafts proof.md, refinement and selection are skipped, a single verification query runs as the commit wave, and a judge finalizes. That query, r3_verify.md in the run directory, is assembled by the orchestrating Claude Code session through shell concatenation, and none of the r3_q query files of the longer route are written. The `/math-proof:siege` skill names this path the SHORT tail, as opposed to the FULL tail.